**Async tools and `session.status_idle`**

Async tools in a Claude Managed Agents (beta) session let the agent continue while a tool call waits for your answer. Because of this, `session.status_idle`, the event that signals the agent is waiting for input, can come much later or never. The `stop_reason.event_ids` list of waiting calls on that event can also be incomplete. Answer each call when its own event arrives. Several idle events can list the same call, so run each call only once.